`null` rows for `tags.claude_apps` (chat and session tags) in Claude Platform's Usage and Cost Analytics API hold more than usage from untagged chats and projects. In these beta reports, which use the header `analytics-usage-cost-2026-08-24`, the rows also include:

* usage from apps where members can't set tags
* usage that occurred in a project but has no project recorded
* some usage in a tagged chat or session, because the app didn't send the tag with it
* part of the cost of each claude.ai Research run, even if the chat has a tag

Such rows are expected, even for a required tag.